**Saying no and pointing to an alternative in one Managed Agents event**

Refusing a tool call and steering the agent take a single event in Claude Managed Agents. Here the client blocks a paused call and names the file the agent should read:

```json
{ "type": "user.tool_confirmation", "tool_use_id": "sevt_def456", "result": "deny", "deny_message": "Read .env.example instead" }
```

The suggestion comes back to the agent as the rejected call's tool result, which gives it a basis for changing course. A denial is valid without it, since the field holding the text, `deny_message`, is optional.